No index to build, no index to maintain and no index to upload to a server: Anthropic's coding tool needs none of these steps to explore a repository. It operates on the developer's own machine and proceeds the way a human engineer would, by traversing directories, opening and reading files, searching with grep, and tracing references across the code. Anthropic described this approach in "How Claude Code works in large codebases" (May 14, 2026) as the way Claude Code navigates.